**Worked example: an afternoon of experiments with the Agent SDK workshop demo**

Priya has the guided demo from Anthropic's Agent SDK workshop, a Python briefing agent on the Claude Agent SDK that runs `claude-sonnet-4-6` by default. She wants to learn what each part contributes.

**Build up the layers.** She runs `./workshop demo` from the repo root four times, flipping one more switch in `config.py` between runs, and ends with:

```python
ENABLE_TOOLS = True
ENABLE_SUBAGENTS = True
ENABLE_MEMORY = True
```

The request stays the same, a briefing on the fictional Tinplate Merchant Systems. The first switch adds tools, the second adds sub-agents, and the third adds hooks with a persistence tool. Each SDK primitive brings its own capability, and she never has to write an agentic loop.

**Trace a switch to its code.** Curious about `ENABLE_SUBAGENTS`, she opens `agent.py` and reads `build_options()`, where the agent's SDK options are built. One block there belongs to that toggle, as one block belongs to each of the others. According to the workshop, those options are the entire API surface that production agents need.

**Test memory, then erase it.** She tells the agent "I prefer bullet points over paragraphs", watches for a `save_memory` tool call, exits and runs again to see the note load. Next she runs:

```bash
./workshop reset
```

The command clears the saved memories, and on the following run the agent has forgotten her preference.

**Change the model.** For a last experiment she sets the demo's `MODEL` setting to `"claude-opus-4-6"` and re-runs it, leaving the three switches on. She then asks for a comparison briefing of Tinplate and Bucklefern Commerce Holdings.